**I figured a Haiku model reading pictures of financial tables would just give me loose paragraphs. What does the output actually look like?**

In the sample run of the Claude Cookbook recipe "Using Haiku as a sub-agent" (March 13, 2024), Claude Haiku 5.5 read page images of Apple's Q4 FY23 financial statements and returned structured Markdown tables, following a prompt from Claude Opus 5.5 that requested tables. The tables covered total net sales, net sales by category, and products versus services. One row listed Q4 FY23 total net sales of $89,498 million against $90,146 million in Q4 FY22. Haiku 5.5 also flagged a gap: it noted that the filing or release date was not explicitly stated in the pages provided.